**`v1alpha1` in `status.storedVersions` on GKE 1.37.2-gke.1325000**

`status.storedVersions` shows the API versions that objects of an Agent Sandbox resource type have been stored as. If a GKE cluster reached 1.37.2-gke.1325000 while a type still recorded `v1alpha1` there, GKE cannot update that type. `kubectl api-versions` goes on printing both `v1alpha1` and `v1beta1`, and no Claude Managed Agents session gets or resumes a self-hosted sandbox. The log of the dispatcher installed by the `cma-sandboxes` Helm chart has `failed to convert object version` and `connection refused`. This command prints what one type records:

```sh
kubectl get crd sandboxes.agents.x-k8s.io -o jsonpath='{.status.storedVersions}'
```